All 117 Type 2 diabetes codes sit under the category prefix "E11", and Claude can retrieve the whole family through the ICD-10 connector. The result shows which codes are parents and children of one another and how complications progress. Full family trees under a category prefix like this one come from the connector's `get_hierarchy` tool.